A tech lead has watched team playbooks go stale because nobody has time to revise them. Before relying on Claude agents in Notion for coding tasks, he asks who will keep the agents' know-how current.

Largely Claude itself, by the account of Notion product manager Eric Liu. In External Agents, Notion's feature built on Claude Managed Agents, that know-how lives in skills, which cover how an agent does its work. Liu said a lot of these skills are "basically auto-maintained." The update follows finished work: once there is a merged pull request or a completed task, Claude identifies the lessons the agent can learn and feeds them back into the skills as updates. Liu's claim covers a lot of the skills, and he did not say it covers all of them.